**Reply to a cost analyst: the cache lines in Claude API usage data**

You asked why our Claude Messages API responses report two kinds of cache write. Prompt caching lets the API resume from a stored prefix of a prompt, and a stored entry has a lifetime. The default is 5 minutes. Some of our follow-up calls arrive later than that, so for part of the prompt we use the 1-hour duration, which Anthropic offers at additional cost. The engineers request it by adding `ttl` to the cache marker:

```json
"cache_control": {
  "type": "ephemeral",
  "ttl": "1h"
}
```

Every platform that supports prompt caching offers this duration.

A response then breaks the writes down by lifetime:

```json
{
  "usage": {
    "input_tokens": 2048,
    "cache_read_input_tokens": 1800,
    "cache_creation_input_tokens": 248,
    "output_tokens": 503,
    "cache_creation": {
      "ephemeral_5m_input_tokens": 148,
      "ephemeral_1h_input_tokens": 100
    }
  }
}
```

Be careful not to double-count in your spreadsheet. The 248 in `cache_creation_input_tokens` is the sum of the values inside `cache_creation`: 148 tokens written for 5 minutes and 100 written for 1 hour. Use either the total or the two parts.

You also flagged rows with `ephemeral_5m_input_tokens` above zero for an endpoint whose code requests no 5-minute caching. That endpoint uses web search, a server tool, and server tool results are cached automatically, which explains those unrequested writes.

If cache reads drop on an endpoint that keeps the default lifetime, ask first whether its calls still land within 5 minutes of each other.